**`UserMessage` after tool execution in the Claude Agent SDK**

`UserMessage` is the message type that carries tool output in the Claude Agent SDK's agent loop, in both Python and TypeScript. After Claude requests tools, the SDK runs each one, collects the results and yields a `UserMessage` with the output. Each set of results also feeds back to Claude, which uses it for its next decision. For instance, when Claude calls `Bash` to run `npm test`, the test output appears in a `UserMessage`.